A contract negotiation simulator on Claude Opus 4.5 runs long role-play sessions with thinking enabled. Its history fills up faster than the visible dialogue suggests.

Earlier turns' thinking blocks, the reasoning Claude generated before each reply, explain the gap. The Claude API keeps previous thinking blocks by default on these models:

- Claude Opus 4.5 and later Opus models
- Claude Sonnet 4.6 and later Sonnet models
- Claude Haiku 5.5
- Claude Fable 5.2, Claude Fable 5.1, and Claude Fable 5
- Claude Mythos 5.2, Claude Mythos 5.1, Claude Mythos 5, and Claude Mythos Preview

On these models, kept blocks count toward the context window like any other input tokens. The simulator's space budget should include them. If the developer wants that room back for dialogue, thinking block clearing overrides the default.